An administrator tracks token use per model for an internal research assistant. Reading a response where Claude Fable 5 was blocked and Claude Opus 4.8 answered, he wonders whether the input total at the top adds both attempts together.

It does not. For a turn served through server-side fallback on the Messages API (beta `server-side-fallback-2026-06-01`, supported on the Claude API and Claude Platform on AWS), top-level `usage.input_tokens` is counted once for the turn, and `usage.output_tokens` reflects the answer.

Take a response whose `usage.iterations` lists 408 input and 0 output tokens for `claude-fable-5`, then 412 input and 264 output tokens for `claude-opus-4-8`. Its top-level usage reads `"input_tokens": 412, "output_tokens": 264`, rather than a summed input figure.

For exact per-model attribution, his report should read `usage.iterations`, which records each attempt's model and token counts separately.